Thinking support among Claude 4.x models on Claude Platform spans six model IDs. Four are Opus models: `claude-opus-4-8`, `claude-opus-4-7`, `claude-opus-4-6`, and `claude-opus-4-5-20251101`. One is a Sonnet model, `claude-sonnet-4-6`, and one is a Haiku model, `claude-haiku-4-5-20251001`. Thinking is the work that Claude does before it answers.